**I've seen Rhizome AI called a "coworker." Does that mean it just answers regulatory questions from general knowledge, like a chatbot?**

That is not how Rhizome presents itself. Its Claude Marketplace listing calls Rhizome an "AI Regulatory Coworker" and says that it researches comprehensively in order to answer based on facts it can directly tie to more than 130 indexed health authority databases (written ">130" in the listing). By Rhizome's account, then, an answer rests on material traceable to those indexed databases. This fits the listing's other headline claim, that answers to FDA, EMA or other health authority questions come with exact, page-level citations.